**How to configure a self-hosted Claude Managed Agents server for workload authorization grants**

Workload authorization grants (WAG, in beta) let your server obtain an OAuth access token per agent. As the operator, repeat this procedure once for each MCP server.

1. Ask the owners of the authorization server and the MCP server to set up their servers to accept grants. Both must also confirm, before step 3, that no port needed for grants has a service that trusts requests from your network.
2. Verify that the procedure fits. List agents through the API, then read a server's `info`-level log. Continue only if the `/v1/agents` `request` line shows status `200` and has no `workspace` field. If that field is present, stop, since these steps can then open other hosts.
3. Edit the settings file. Allow host and port for the MCP server, the authorization server and its token endpoint, then list the authorization server.
4. Review every host entry for missing ports, new private hosts, and an overriding `CMA_MCP__ALLOWED_HOSTNAMES` variable.
5. Restart the servers.

The settings for step 3 look like this:

```yaml
mcp:
  allowed_hostnames:
    # Keep your other entries here
    - mcp.example.com:443
    # The issuer URL and the token endpoint share this host
    - login.example.com:443
agent_identity:
  # Keep your own issuer and signing key settings here
  wag:
    authorization_servers:
      - issuer: https://login.example.com
        # client_id: cma-deployment-1  # If it requires a client
        urls:
          - https://mcp.example.com/tickets
```

Add `client_id` when the authorization server requires a client. With Keycloak, put the full URL of just one MCP server in `urls`.

After the restart, each server has to log three things: your `mcp.allowed_hostnames` list, `workload authorization grants are signed`, and `cma-server listening`.